Meera runs a small online tea shop and takes payments through Pine Labs. Every morning she clicks through several dashboards to learn what sold, what settled and whether payments are going through. She would prefer to type a question and read an answer.

Pine Labs Payments Assistant, a plugin listed in the Claude marketplace, is made for this. It connects Claude to a Pine Labs merchant account, so the merchant can ask about payments data in plain language without hopping between dashboards. The data covers orders, transactions, settlements, subscriptions and success rates. The plugin also offers integration help for developers. Meera adds it to Claude, signs in with her Pine Labs credentials, and then asks about her orders and payouts in ordinary sentences.